**Credential refresh waits on another Claude Code process**

*I run several Claude Code processes at once. One sits waiting while another runs my `awsAuthRefresh` command. Can it run the command on its own?*

It can, on Claude Code v2.1.286 or later. Set `CLAUDE_CODE_DISABLE_AUTH_REFRESH_LOCK` to `1`, and that process runs its refresh command itself and does not wait while another process runs it. The variable covers both the `awsAuthRefresh` command and the `gcpAuthRefresh` command.

To apply it every time `claude` runs, add it under the `env` key in `~/.claude/settings.json`:

```json
{
  "env": {
    "CLAUDE_CODE_DISABLE_AUTH_REFRESH_LOCK": "1"
  }
}
```